`commit_sha` and `ref` are string-or-null fields of the plugin marketplace validation report in the Plugins API for Claude Enterprise organizations. For an archive uploaded to Validate Plugin Marketplace Archive, `commit_sha` holds the full SHA of the commit recorded in the archive's comment, as a Git host's download writes it. That value is not verified, and the field is null when no such commit is recorded. The `ref` field is null for an uploaded archive.